**Priority Tier and upgrades from Claude Opus 4.x**

Priority Tier commitment holders get a specific instruction in the Claude Opus 5.6 migration checklist: plan capacity without Priority Tier. It is addressed to customers who have a commitment and whose starting model is Claude Opus 4.8, Claude Opus 4.7, Claude Opus 4.6, Claude Opus 4.5 or Claude Opus 4.1. The item is not listed for migrations from Claude Opus 5, Claude Opus 5.5 or the Sonnet models.